**Q: I'd like to join our Claude Code telemetry against user records from Anthropic's admin APIs. Which field lines up with those IDs?**

Use `user.account_id`. When the user is authenticated, Claude Code's OpenTelemetry metrics and events carry it as the account ID in the tagged format that matches Anthropic admin APIs, such as `user_01BWBeN28...`. A second attribute, `user.account_uuid`, holds the account UUID and also appears only when the user is authenticated.

Both fields answer to one variable, `OTEL_METRICS_INCLUDE_ACCOUNT_UUID`. Despite its name, it governs `user.account_id` as well as the UUID. It defaults to true, so if the fields are missing, check whether that variable was changed or whether the session was unauthenticated.